**Q: `differentiation.json` for math: what goes in subject, standard and anchor task?**

Anthropic's `k12-lesson-differentiation` skill (anthropics/k12-teacher-skills) writes lesson content into `differentiation.json`, whose `shared` data holds content common to the tiers. The math mapping sets these fields:

- `shared.subject` is `"Mathematics"`.
- `shared.standard_code` and `shared.standard_text` hold the CCSS-M standard, verbatim.
- `shared.anchor_task` holds the shared problem context or hook.

The word "verbatim" covers both standard fields, so the standard's code and its text are copied exactly, not paraphrased. The mapping decides content and which page carries it, and it never decides layout.